**Fast mode on Claude in Microsoft Foundry**

Claude in Microsoft Foundry offers fast mode for Claude Opus 5.5 as of October 15, 2026. The availability comes with a hosting condition: it covers deployments hosted on Azure. It was announced on the same day that fast mode for Claude Opus 5.5 came out of research preview. A Foundry developer therefore checks two things, that the model is Claude Opus 5.5 and that the deployment is hosted on Azure.